**Questions about `ant apply` in the Managed Agents self-hosted sandbox demos**

These answers concern the `managed-agents/self-hosted-sandboxes` directory of Anthropic's claude-quickstarts repository, which has four poller demos and five webhook-started variants for Claude Managed Agents.

*What does `ant apply .` do in a poller demo?*
It turns files into resources: the agent from `agents/`, the environment from `environments/`, and, in `docker-memory/`, the memory store from `memory_stores/`. Their IDs go into `claude-lock.json`, which the scripts read. After an edit, a second run updates the same resources.

*Is anything left to do by hand?*
In the poller demos, one step remains. The environment key has to be minted in the Console for the environment that `ant apply` created.

*Where do the webhook variants get their resources?*
From `webhook-demo/`. Running `ant apply .` there creates the one agent and one self-hosted environment that all five variants share.

*Why are those files not in the parent directory?*
There are two reasons. First, `ant apply` walks the directory it is given, so a run in the parent would create the four poller demos' resources as well. Second, it writes `claude-lock.json` beside the first directory it is run from and then finds that file from any directory below. A lockfile in the parent would therefore capture the poller demos' IDs where their `start.sh` does not look.

*Why do the webhook variants not reuse the poller demos' environment?*
A self-hosted environment is one queue. A poller and a webhook handler attached to the same queue would compete for its sessions, so the webhook variants have a different environment.